A truncated or padded skill file can be caught before any hashing: if a Model Context Protocol server announced 18433 bytes and the read returns another length, verification has failed just as it would on a digest mismatch. The same number lets a host application budget a skill ahead of fetching. SEP-2640, the Final Skills Extension proposal created 2026-04-23, requires this raw byte count as `size` on every `resources` item.

```json
{
  "uri": "skill://pdf-processing/references/FORMS.md",
  "digest": "sha256:e6f7a8b9...",
  "size": 18433
}
```